**The Chief of Staff breakout in Anthropic's agent-sdk-workshop**

Anthropic's agent-sdk-workshop repository includes a breakout exercise called the Chief of Staff Agent, kept in the folder `02-breakouts/chief-of-staff`. Participants build an agent with three jobs: managing an executive's calendar, preparing briefings for meetings, and drafting communications. The workshop describes this as workflow automation that gives one senior person the leverage of three.

A fictional situation frames the work. You play chief of staff to the CEO of a startup, and the board meets tomorrow. The agent has to gather the right information and turn it into something the CEO can actually use. The target is 90 seconds of reading in place of 20 minutes of back-and-forth.

All of the agent's material is mock data, and it comes in three kinds:

| Kind | What it holds |
|---|---|
| Calendar | Meetings for the next few days, with context-rich notes |
| Documents | Board pre-read questions, a draft of Q1 priorities, and account notes for an upcoming customer call |
| Knowledge base | The executive's communication preferences, board protocol, and email templates |

A board briefing can touch all three kinds. The meeting belongs to the calendar, the pre-read questions are among the documents, and board protocol sits in the knowledge base.

A larger version of the same idea lives in a separate repository. In anthropics/claude-cookbooks, the example at `claude_agent_sdk/chief_of_staff_agent` is more elaborate than the breakout, with sub-agents for financial modeling and with compliance checks. The workshop recommends studying it afterward.